"Never trust and always verify" is one of the three principles that define Zero Trust, alongside assume breach and least privilege. In Anthropic's guide on Zero Trust for AI agents, it means that every access request undergoes authentication and authorization regardless of origin. A request that comes from inside the corporate network therefore gets the same scrutiny as a request from an external IP address.